The Model Context Protocol (MCP) was built and open-sourced by Anthropic. In Anthropic's customer story on IFS Nexus Black, a maker of AI software for industrial companies, MCP is described as making connections between systems easier, including legacy infrastructure that has traditionally been hard to integrate. The story says this allows Claude to bridge data silos, separate stores of information that have long complicated industrial operations.